Renata runs marketing for a small accounting software firm and spends her Mondays inside LinkedIn Campaign Manager. She wants Claude's help with several recurring jobs, from checking the account's health to writing up last month's numbers, and she wonders whether one add-on covers them.

LinkedIn Ads Skills by PaidSync.ai is a plugin listed in the Claude marketplace for this kind of work. It provides LinkedIn Ads skills for Campaign Manager in six areas: an account audit; wasted spend by job title, seniority and company; an Insight Tag and conversion tracking check; Lead Gen Forms review and build; campaign build; and a results recap. Renata's health check falls under the account audit, and her monthly write-up falls under the results recap. She gets the plugin through the "Add to Claude" link on its marketplace page.